A company's figures on pipeline, revenue and customers sit in the business systems it already uses. Answering questions about that data, by drawing on those existing systems, is the stated purpose of a plugin in the Claude marketplace. Described in its own listing as "the data agent built for everyone," the plugin is named Coefficient SuperAgent.